An unbalanced set of categories in an eval for a Claude API application might catch an outside reviewer's eye, yet the person who wrote the eval may have a good reason for it. Authors almost always hold context that explains decisions a newcomer would mark as faults. A reviewer therefore describes what was noticed and suggests what might change, without ruling the choice wrong. That is the intended form of eval audit findings: observations and suggestions.